**Testing recall after Dreaming from the terminal**

Checking what a Claude Managed Agent recalls from a dream's output store takes three `ant` CLI steps in Anthropic's "Agents that remember" workshop. The question goes in as a `user.message` event through `ant beta:sessions:events send`, and the answers are followed with:

```bash
ant beta:sessions:events stream --session-id "$SES_E" --max-items -1 --format pretty
```

Both need a session, whose ID is stored in `$SES_E`, mounted on the new store `$MEM_OUT`. That session is created first, from the agent ID `$AGENT` and environment ID `$ENV`, by `ant beta:sessions create`:

```bash
ant beta:sessions create --agent "$AGENT" --environment-id "$ENV" \
  --resource "{\"type\":\"memory_store\",\"memory_store_id\":\"$MEM_OUT\"}"
```